A small shop owner keeps a parcel overview open on a laptop and on a second screen in the stockroom. When a shipping email arrives, the stockroom screen stays stale until somebody reloads it, and the freelancer who adapted the email agent demo from anthropics/claude-agent-sdk-demos has been considering a timer that refreshes the page.

The design in the demo's UI State and Components Specification makes the timer unnecessary. UI state is the persistent, structured data behind the interface, such as packages, expenses or tasks. The specification says that changes to it propagate immediately to all connected clients, broadcast in real time over WebSocket. A listener writes the new package data with `uiState.set(stateId, data)` on its `ListenerContext`, the update goes out to both screens, and the React components that render that state re-render automatically.